User profiles, which let Anthropic separate each end customer's Claude API traffic from the rest of an organization's traffic, are unnecessary when only your own company uses Claude. An end customer is a customer who uses Claude through your product or platform, and a company with purely internal usage has none. Whether you need user profiles depends on who the requests are for.